**Worked example: sizing a variant sweep in Claude for Manufacturing**

An engineer using Anthropic's Claude for Manufacturing plugin wants several versions of a ribbed part. The plugin's design-space-explore skill generates CAD variants by applying different parameter values to a base model, and it instructs Claude to get the plan approved before generating anything.

The plan has three parts. It lists each parameter with its range. It names the step or sampling strategy, which may be a fixed step, a set of named values or a sampling method, and gives the reason for choosing it. It ends with the resulting number of variants, written as a number and not left implied by the ranges. The skill's own example reads:

> *"wall_thickness 3.0 to 5.0mm in 0.5mm steps (5 values) × rib_count 2 to 4 (3 values) = 15 variants. Confirm before I generate?"*

Scale changes the result quickly. Five parameters with five values apiece produce 3,125 combinations, though such a plan can sound reasonable when described in words. For that reason Claude is told to compute and show the actual count every time, so that the engineer decides from the number.

Nothing else limits the run. A file export has a natural ceiling, but a live CAD connection has none and makes 3,000 low-value variants exactly as easily as 30 good ones. Asking first is the only check.

The approval is recorded in `variant_count_confirmed`, a field on the variant manifest, which is the skill's record of the run. Confirmation is a hard precondition, so the field is always `true` on manifests this skill produces. It can read `false` only on a hand-authored manifest that never passed through the skill, and so the consuming skill, `trade-study-report`, still has to check it.